**MCP connector (Claude API beta): a two-part request in Go**

The MCP connector gives Claude access to the tools on an MCP server, which the request identifies by URL. In the Anthropic Go SDK it is configured on `client.Beta.Messages.New`, and it takes two pieces. `MCPServers` defines the server, while a `BetaMCPToolsetParam` inside `Tools` names that same server. Neither piece is sufficient alone.

```go
MCPServers: []anthropic.BetaRequestMCPServerURLDefinitionParam{
    {URL: "https://mcp.example.com/mcp", Name: "my-server"},
},
Tools: []anthropic.BetaToolUnionParam{
    {OfMCPToolset: &anthropic.BetaMCPToolsetParam{MCPServerName: "my-server"}},
},
```